# Beta or generally available? Reading status in four Anthropic C# SDK releases

A feature in the Anthropic C# SDK may arrive as a beta or become generally available (GA). Four releases from September 2026 show both statuses side by side.

## Moved to GA

- **Cache diagnostics.** Version 12.51.0 (2026-09-28) made them GA. The `diagnostics` member appears on `Message` and on `MessageCreateParams`.
- **Organization API endpoints.** These became GA in version 12.52.0 (2026-09-30).

## Delivered as beta

- **Compaction.** Version 12.48.0 (2026-09-15) introduced the `compaction` parameter and signed compaction blocks in beta.
- **MCP tunnels.** MCP stands for Model Context Protocol. Within this beta, version 12.52.0 put a read-only `transport` object on `Tunnel` and began returning the one-time relay `token` in the tunnel create response.

## Related additions

Version 12.49.0 (2026-09-18) gave the tool runner a `CompactBeforeNextTurn()` method, three days after the beta `compaction` parameter appeared.

Version 12.52.0 also expanded the Admin API. It added Claude Enterprise analytics, spend limits, and RBAC (role-based access control) groups and roles. Per-user usage and cost reports joined the Admin API analytics, and Plugins and Plugin Marketplaces were added too.

## One release, two statuses

Status belongs to a feature, and a version number alone does not reveal it. Version 12.52.0 carried the GA milestone for the Organization API and the changes to the MCP tunnels beta in a single release.